**What stops working when CLI scripts switch to Google Cloud**

An audit of scripts headed for Claude Models on Google Cloud (Anthropic managed) should flag two things in calls to `ant` (latest release, 1.43.0 at minimum). One is a URL override that the CLI makes no use of on this platform, whether it appears as the environment variable `ANTHROPIC_BASE_URL` or as the flag `--base-url`. The other is a subcommand that isn't supported here at all, `ant beta:worker`.